**Q: My everyday AWS credentials are valid, but our Bedrock access lives in a different account and needs cross-account credentials. I tried `awsAuthRefresh` in Claude Code and it never kicks in. What should I use?**

Use `awsCredentialExport`. The `awsAuthRefresh` command runs only when your AWS credentials are expired, and yours aren't, so it stays idle. `awsCredentialExport` works differently: Claude Code runs its command at session start and on each credential reload, even when the credentials in the AWS default credential provider chain are still valid. That makes it the right setting when your Amazon Bedrock account requires cross-account credentials that differ from the ones the default provider chain would resolve. Add it to your Claude Code settings file with a command that prints the credentials as JSON.